**Answering Claude before a slow custom tool has finished**

Some custom tools take a long time to run, and an application using the Claude API may want to respond to Claude's call without waiting for completion. Async tool calls make that possible in two stages: a first `tool_result` block answers the call early, and a later `tool_result` block brings the finished output. The optional field on `tool_result` that enables this pattern is named `status`.